While going over a release with six new features, in-house lawyer Amara finds that five are routine. The sixth, a referral rewards feature, came up in the review as a concern that one line of commentary cannot settle.

The Product Legal plugin, listed in the Claude marketplace, has a skill for this step called feature-risk-assessment. It performs a deeper risk assessment of a single feature or product area, and it is meant for when the launch review found something that needs more than a line item. Its analysis is structured, and it covers what could go wrong, how likely that is, and how bad it would be.

The order of work follows from that condition. Amara first runs launch-review, the skill that checks a full launch against her framework and risk calibration. She then points feature-risk-assessment at the one feature that needs more depth.